The web fetch setting on the Claude Console's **Capabilities** page lets organization admins turn the web fetch tool off for their organization. It was announced on October 20, 2026. The effect of "off" differs by product: a Messages API request that includes the web fetch tool fails with a 400 error, while in a Claude Managed Agents session a `web_fetch` call returns an error result to the agent. Admins who leave web fetch on can set allowed or blocked domains for it on the same page.